Provider support and gateway forwarding are the things to verify before agents on a self-hosted Claude Managed Agents server get built-in web access. Does the inference provider support the tools the agents will need? And if a model gateway is in use, has its owner confirmed that both tool definitions pass unchanged to a provider able to run them? A gateway that rejects them makes every turn fail for agents with the default toolset. The definitions in question are those of `web_search` and `web_fetch`.